**Models and effort in Claude Code 2.1.280**

Claude Code is Anthropic's agentic coding tool for the terminal and IDE. Version 2.1.280 changed which model a session starts on and how a saved effort level is treated.

The release added Claude Opus 5.5, whose model ID is `claude-opus-5-5`, and made it the default Opus model. Opus 5.5 has a 1M context window and was listed at $4/$20 per Mtok (million tokens), with cache reads at $0.20/Mtok. The cache-read figure belongs to Opus 5.5 alone, because that price differs from model to model.

A second change concerned plans. Pro and Team Standard had used Sonnet as their default model, and 2.1.280 switched both to Opus. This brought them into line with Max, Team Premium and Enterprise.

Effort is a level that the user picks with the `/effort` command. By this release `/effort` had become per-model, and some users still had a level saved from before that change. From 2.1.280, such a saved level no longer applied to newly released models such as Opus 5.5. Those models start at their own default effort and stay there until the user picks a level.

Three other models, Opus 4.7, Opus 4.8 and Fable 5, were adjusted as well. Each had been holding its launch-default effort over other choices. Version 2.1.280 stopped them from holding that default over any of the following:

- `/effort` in `-p` (headless) use or in the Agent SDK
- an `effortLevel` set at project level, in managed settings or through `--settings`
- a per-model level